**From a client's request to a draft quote with Claude**

A client's request can become a draft quote, quotes still awaiting a reply can be followed up, and old offers can be converted into templates. Suppliers' price lists and confirmations can be loaded, and groups and events can be set up. A Claude marketplace listing names all of these as things a user can do by talking to Claude with itinovo CRM, the plugin for the travel-industry CRM itinovo.